A Claude Code key is a per-user API key that Claude Code mints at sign-in, inside the Claude Code workspace that Anthropic creates automatically in a Claude Platform organization. The Claude Console doesn't let you create keys in that workspace by hand. The key depends on its owner's membership: removing the owner from the workspace or from the organization makes it stop working, which sets it apart from a workspace key.